Priyanka runs IT for a logistics company whose developers use Claude Code every day. She wants the whole team working at the same setting, and she would prefer not to message each engineer and ask them to match it by hand. Her question is whether an administrator can decide this once for everyone.

An administrator can. An entry in Anthropic's Claude changelog dated Dec 8, 2026 announced that admins can now lock the effort level in Claude Code for everyone in their organization. The lock is applied through managed settings, and its result is that everyone works at the one level the admins choose. The changelog lists the update under the IT and admins department. Priyanka picks a single effort level, sets it in managed settings as `lockedEffortLevel`, and her developers running Claude Code 2.1.340 or later work at that level.